An engineer at a solar installer is filling in an on-call runbook for an agent that pulls permit status from a county records service. One line reads "longest wait if the records service freezes mid-call," and nobody on the team has put any time limit in the Go code.

The agent runs on Claude Managed Agents, in beta, with a self-hosted worker that wraps the records service as an MCP (Model Context Protocol) server. For the Go SDK, and equally for the Python SDK, the worker has a tool call limit of 325 seconds. When the MCP client carries no timeout, that limit is the backstop: the hung call becomes an error tool result only when it fires. The runbook entry is therefore 325 seconds. A TypeScript worker has a different backstop, the MCP SDK's default request timeout of about a minute. An MCP client timeout can shorten the wait.